**How do I get an audit trail out of a Claude-built forecast?**

Our leadership's opening question is always "what did you change?" I was going to have Claude write a summary memo. Isn't that enough?

The memo answers a different question. Add this to your prompt for each scenario: "list the assumptions you changed and by how much." That instruction makes Claude produce an assumptions log, which is the audit trail leadership asks for first.

The two documents split the work. The log shows the what: which assumptions moved in the base, upside and downside cases, and the size of each move. The memo explains the why: what drives the difference between the scenarios. Request both in the same prompt so that you have each one ready for the review.